The Claude API Rust SDK, published as the `anthropic` crate, is in beta. Because of that status, a minor release, for example a move from 0.1 to 0.2, can change its interface. After installation, Cargo keeps the crate's source under `~/.cargo/registry/src/`. Two items there serve as references: `api.md` is a list of every method, and `examples/` holds complete programs.